# Worked Example: Testing a Flagged Finding in the Claude App

A researcher uploads a survey CSV on study habits and GPA to the Claude app and receives a correlation matrix, a grid relating each pair of variables. Claude flags two findings: attendance outpredicts study hours on GPA, and screen time barely touches GPA directly.

The attendance finding is not ready for a committee yet. It could be real, it could be a confound (another variable behind the apparent link), or it could be peculiar to this sample, and the chart displays each of those the same way. Three follow-ups move the work forward.

**Split by a third variable.** With the attendance-GPA scatter plot open, the researcher checks whether the relationship survives:

```
Split the attendance-GPA relationship by study hours. For students in the top quartile of study time, does attendance still predict GPA?
```

**Rehearse with a quiz.** The next prompt tests the researcher's own reading:

```
Quiz me on the matrix. Show me a few cells and ask what I'd conclude — catch me if I read causation into a confound.
```

Claude chooses cells, the researcher states a conclusion for each, and Claude catches overclaims before the committee has the chance to.

**Draft the write-up.** The last request produces text for the report:

```
Write the paragraph about attendance and GPA for my report, based on what the chart shows. Flag where I should hedge.
```

Claude's paragraph rests on what the chart showed and marks the places that need cautious wording. The researcher edits from that draft and makes the final call on which findings hold up.